A Workspace's member list arrives from the Claude API in pages, and a client moves between them by naming an object ID as a cursor, meaning a marker of where to continue. On the List Workspace Members endpoint, moving forward uses the `after_id` query parameter, moving backward uses `before_id`, and page size is controlled by `limit`. None of the three is required, so a first request can omit them all:

```
GET /v1/organizations/workspaces/{workspace_id}/members
```